**Worked example: three finance tasks with OnePay and Claude**

The Claude marketplace listing for the OnePay integration suggests three tasks: reviewing last month's budget, analyzing a category of spending, and saving up for a next milestone. Suppose a user with OnePay connected to Claude takes them in order. The listing gives tool names without descriptions, so the tools below are matched to each task by name.

**Task 1: last month's budget.** The user asks Claude where their money went last month. The listing says transactions can be examined by date, merchant or category, and this request turns on date. Each OnePay account type has a transaction tool:

```
get_banking_transactions
get_credit_card_transactions
get_pay_later_transactions
get_invest_transactions
get_crypto_transactions
```

**Task 2: one category.** Next the user picks a single category of spending and asks Claude to analyze it. This is the category view, and a follow-up about a particular store would use the merchant view. The listing gives understanding one's spending as the reason for this kind of drill-down.

**Task 3: the next milestone.** The user then turns to saving. Two tools have names tied to that subject, `get_savings_goals` and `get_pay_autosave_enrollment`. The listing adds that a user can monitor their investment portfolio and crypto holdings alongside their cash, so those holdings can be part of the same conversation.

Three more tools lie outside the five account types and have names that refer to earnings, InstaPay availability and rewards conversion: `get_atwork_earnings`, `get_atwork_instapay_availability` and `get_rewards_conversion_rates`.